**Session threads separate context, not resources**

Session threads are the context-isolated event streams in which agents run during a Claude Managed Agents (beta) multiagent session. Every agent gets its own, along with its own conversation history. The isolation ends at context. A session has one sandbox, one filesystem and one set of vault credentials, and all of its agents share them regardless of which thread they work in.